In a fitness-class app for Windows, the row of small tiles meant for individual attendees stays empty even though the tiles were created, positioned and made visible. The Zoom plugin's Custom UI example for the Zoom Meeting SDK (anthropics/knowledge-work-plugins) covers this case: normal video elements need `Subscribe(userId)`, and without it they show nothing. A normal element, of type `VideoRenderElement_NORMAL`, displays one specific participant. The example takes each `userId` from the participants list and subscribes an element to it:

```cpp
unsigned int userId = pUserList->GetItem(i);

IVideoRenderElement* pNormElement = nullptr;
err = pVideoContainer->CreateVideoElement(&pNormElement, VideoRenderElement_NORMAL);

INormalVideoRenderElement* pNormal =
    dynamic_cast<INormalVideoRenderElement*>(pNormElement);

pNormal->Subscribe(userId);
pNormal->SetResolution(VideoRenderResolution_360p);
pNormal->Show();
```

Here `pUserList` comes from `GetParticipantsList()`, and the developer should add the `Subscribe` call for every tile in the gallery.